**Migration guide: adapting a disconnect routine written for Linked billing to Claude sign-ins**

Linked billing and signing in with Claude (a Beta Service, subject to change) share endpoints, client authentication and token requests, so reusing code is tempting. Revocation needs changes.

**1. Identify the target with `token`.** A sign-in has no user profile, and no `connection_id` appears in its token response. A routine built around those values has nothing to send. For a public client, meaning one that sends no client assertion, the complete parameter set is two fields, shown here in Python:

```python
params = {
    "client_id": client_id,
    "token": newest_refresh_token,
}
```

**2. Branch on `offline_access`.** With that scope, the sign-in created a sign-in connection. Sending its newest refresh token, or the access token that arrived with it, ends the connection and every access and refresh token under it. Without that scope, no connection was made: send the access token, which ends only itself.

**3. Accept an empty list.** In the second case `revoked_connection_ids` in the response is empty. A check that treats an empty list as failure would misreport a normal result.

**4. Revisit the error handler.** The OAuth protocol errors carry over to sign-in, apart from the billing-related ones, but several cases differ. `unauthorized_client` needs the most care:

| Where | Cause | Response |
| --- | --- | --- |
| Revocation endpoint | Public client sent `connection_id` or `user_profile_id` | Send `token` |
| Code exchange | **Offline access** turned off after an `offline_access` request was approved | Turn it on, then resend the code, which is still unspent, before expiry |
| Code exchange | Anything else | Contact your Anthropic account team |

Refresh logic shouldn't be copied either, because sign-in has its own refresh rules that replace the ones for billing connections.